An HTTP 403 response to a request that creates a workload identity federation rule in the Claude API may carry a code specific to that endpoint. To check, parse the response body from `POST /v1/organizations/federation_rules` (Create Federation Rule, beta) and read the nested field `error.details.error_code`. The endpoint-specific code paired with status 403 is `sandbox_egress_restricted`. Error handling should not assume every failure carries it, because this method can also fail with the API's general HTTP errors.